**Mapping chat interface buttons to Claude API requests**

A chat product has four controls that touch history. This note says what each must do on a model with preserved thinking, for example Claude Haiku 5.5 or Claude Opus 5.6, where altering anything before a thinking block can invalidate it and lead to a 400 error from the prefix check.

**Reopen.** The backend loads what it stored, both sent and received, and sends exactly that with the new user message. No value in `system`, `tools` or the earlier `messages` may differ. If the product has shipped new prompts in the meantime, the conversation still gets the `system` and `tools` from its last successful request, the version that its newest thinking followed. An older version is no safer, since reverting invalidates that thinking. Safety changes are the exception that must reach it: a removed tool arrives as an appended `tool_removal` block (in a system message, with the applicable beta header), and a changed instruction as an appended system message.

**Try another approach.** This is a fork. The shared history is copied unchanged, and the branch's instruction goes in its first new user message or in a system message following it. When the new conversation has a different history, thinking can't come along, so it opens with a summary.

**Clear old tool output.** Context editing handles this. The backend doesn't cut or summarize the older turns itself.

**Delete sensitive text.** Here validity yields. A secret or personal data that must be deleted is removed from its message and from every message and summary repeating it. A compaction block (the summary returned by on-demand compaction) that holds it is deleted in favor of your own summary. All `thinking` and `redacted_thinking` blocks after the first appearance are deleted too.